**Inspecting tool calls that skip the approval callback**

Suppose a Claude Agent SDK application needs to examine calls such as file reads within its working directories. An approval callback passed as `canUseTool` (Python: `can_use_tool`) will miss them, because those reads execute without invoking it. More generally, a call can be settled by a deny rule, the permission mode, or an allow rule, all of which are evaluated ahead of the callback. The mechanism for allowing, denying, or modifying calls that bypass the callback is a `PreToolUse` hook.